**Token-by-token output for a chat UI: I thought Claude streaming was always a body flag. True on Google's Agent Platform as well?**

That holds for only one of the two Google Cloud offerings. Claude Models on Google Cloud (Anthropic managed) streams when the request body contains this field:

```json
"stream": true
```

Claude Models on Google Cloud (Google managed), the offering that Google operates as part of Agent Platform, streams through a separate endpoint. The request URL ends in `:streamRawPredict`, which is a different endpoint from `:rawPredict`.

For a chat UI built on raw HTTP, the switch to streaming is a body change on the Anthropic managed offering and a URL change on the Google managed one.